Sometimes the body comes back empty, and sometimes curl reports an HTTP/2 protocol error. The smoke test for a weather-briefing app's Claude API call builds its header from the `ant` CLI like this:

```sh
-H "Authorization: Bearer $(ant auth print-credentials)"
```

The fault is a missing flag. With no flags, `ant auth print-credentials` prints the entire credentials JSON rather than the bare token. Putting that JSON in an `Authorization` header yields exactly these symptoms: an empty response or an HTTP/2 protocol error.

For headers, always add `--access-token`, which prints only the OAuth access token:

```sh
-H "Authorization: Bearer $(ant auth print-credentials --access-token)"
```

The flag always reads the named or active profile (the saved login), and a set `ANTHROPIC_API_KEY` doesn't override what gets printed.